**A desktop agent passes on Bedrock and fails on Google Cloud**

If a computer use agent on Claude Sonnet 5.5 or Claude Opus 5.5 runs on Amazon Bedrock but is refused on Google Cloud or the Claude API, check the tool version. Bedrock is where these models still take `computer_20251124`. Going back to `computer_20250124` does not help Claude Sonnet 5.5, which refuses that version on every platform. The single tool that both models accept on the Claude API and Google Cloud is `computer_toolset_20260801`.